**Q: How do I stop Claude Code from running my deployment skill on its own?**

Add `disable-model-invocation: true` to the YAML frontmatter of the skill's `SKILL.md`:

```yaml
---
name: deploy
description: Deploy the application to production
disable-model-invocation: true
---
```

With that field set, Claude no longer triggers the skill automatically, and you invoke it directly by typing `/deploy`. The setting suits task skills such as deployments, where you want to decide when the steps run.

Check two things. The field name must be spelled exactly, hyphens included, because Claude Code ignores unrecognized fields without an error. The YAML must also be valid, since a skill with invalid YAML can still load without this limit.